**I'm new to hillclimb reports. How do I mark a case as test data, keep my own extra info on it, and show the input image that went with the prompt?**

An `Example`, one row of the eval set in the hillclimb state schema (v2), has an optional field for each need. Set `split` to `"train"`, `"val"` or `"test"`. Put any sidecar data in the `meta` object, which accepts arbitrary keys and values. List input artifacts in `attachments`, an array of `Attachment` objects, and the report renders them above the first user turn in the transcript view.

```json
{
  "id": "chart-3",
  "prompt": "Describe the trend in this chart.",
  "split": "test",
  "meta": { "added_by": "charts-team" },
  "attachments": [{ "kind": "image", "ref": "inputs/chart-3.png" }],
  "results": { "baseline": [] }
}
```